Users who want to explore, manage and take action on their data with BigID from within Claude have a marketplace option built for that purpose. It pairs BigID's official connector for MCP, the Model Context Protocol, with a collection of skills that its listing calls optimized. This package is the BigID plugin, and its Claude marketplace page is claude.com/marketplace/plugins/bigid.